# Runbook: input tokens per request are climbing on a Claude API agent

Use this when an agent's input grows without better results. Tokens that never shape the answer can usually go with no loss of quality, but Anthropic found that not every lever saved money, so each step ends in a measurement.

**Step 1. Classify the growth.** Either each new request brings in too much, which calls for input trimming, or old history is accumulating, which calls for context lifecycle management (context editing and compaction). This runbook covers the first case.

**Step 2. Apply one lever.**

- Page boilerplate from the web fetch tool: use its dynamic filtering.
- Large screenshots or photos: apply image resizing.
- Bulky tool output: adopt programmatic tool calling, where Claude issues several calls from code and only the filtered result enters the context. Its documentation cites agentic search benchmarks with 24% fewer input tokens and a higher score.
- A newly attached MCP server: set `default_config: {defer_loading: true}` on the MCP connector and add the tool search tool. On an earlier model, deferring a public GitHub server's toolset cut run cost at equal accuracy, but with no tool search tool in the request, no run called that server's tools.

**Step 3. Check the prompt cache.** Run cache diagnostics and confirm that the cached prefix survived.

**Step 4. Compare whole-run cost.** The levers affect the cache and each other, so only the net result decides whether a change stays.

Caching does not make trimming pointless. With caching enabled on an earlier model, image resizing and tool search further reduced the cost of Anthropic's triage agent, both on 20 real bug reports with screenshots and on a variant with 2.6 times the tokens.